Marco runs sales enablement at a software company and types the guidelines command without naming any files. He is curious where the material will come from.

Tribe AI's Brand Voice plugin for Claude Cowork handles this case with an ordered search. When `/brand-voice:generate-guidelines` receives no sources, it tells Claude to look, in turn, at:

1. whether a discovery report (the output of `/brand-voice:discover-brand`) was generated in the current session;
2. the file `.claude/brand-voice.local.md`, for known locations of brand materials;
3. connected platforms, namely Notion, Confluence, Google Drive, Box, SharePoint and Gong, for existing materials.

Should all three come up empty, Claude suggests that Marco run `/brand-voice:discover-brand` first, so that there is something to build the guidelines from.